**Q: New to Anthropic's Terraform provider here. When a row from the effective spend limits data source has the per-person variant, how do I tell which person it's about?**

Read `user_id`. In the `anthropic_beta_effective_spend_limits` data source, the per-person variant is called `user`, and it has exactly one attribute, a read-only string named `user_id`. Its value is the tagged ID of the member the spend limit applies to.

The variant appears in two blocks of each row in `items`, so the attribute is documented at both `items.scope.user` and `items.source.user`, with the same name, type and meaning. A tagged user ID has the form `user_...`, which is also the form that the data source's optional `user_ids` filter accepts.